**Q: Some turns in my TypeScript Agent SDK session start without anyone typing. How can I find out what set off a given turn?**

A: Read `origin` on the turn's `SDKResultMessage`. It carries the origin that Claude Code assigned, so you can tell what triggered that turn. The type is `SDKMessageOrigin`, which records the provenance of a user-role message and appears as `origin` on `SDKUserMessage`. Its `kind` is one of seven values: `human`, `channel`, `peer`, `task-notification`, `coordinator`, `auto-continuation` or `unclassified`. A turn started by a finished background task is marked `task-notification`, for example, while direct input from the end user is `human`. The `unclassified` kind requires Claude Code v2.1.223 or later.